A video editor already uses a double tap of the Option key for another utility on his Mac, and it now collides with the keystroke that opens Claude. The Claude side is quick entry in Claude Desktop, a text box that opens from any app on macOS 12 or later, and its trigger can be changed.

In Claude Desktop he goes to **Settings > Desktop app** (or **Settings > System**, under **This computer**, in the older Settings layout) and finds **Quick access shortcut**. It offers three choices:

- Double-tap Option, which is the default
- Option + Space
- Custom keyboard shortcut

Switching to Option + Space clears the clash if that combination is free. If another application uses it too, he can create a custom keyboard shortcut that none of his tools claim.